A new engineering manager tries to add a task through a teammate's Claude Code plugin and gets back a three-digit number. He messages the author, Ines, to ask what it means.

Ines has written what the tool-usage guide in plugin-dev's mcp-integration skill, from Anthropic, shows as a poor error message for an MCP (Model Context Protocol) tool. It only relays a raw code:

```
❌ "Error: MCP tool returned 403"
```

The guide's good example says what failed and lists things to check: being logged in, having access to the workspace, and whether the project exists.

```
❌ "Could not create task. Please check:
   1. You're logged into Asana
   2. You have access to workspace 'Engineering'
   3. The project 'Q1 Goals' exists"
```

If Ines rewrites her message in that form, the manager has three specific items to go through himself.